Workbooks with 50+ tabs and thousands of formulas, plus a need for accuracy in DCF (discounted cash flow) and LBO (leveraged buyout) modeling, set the requirements for one company's choice of AI model. After comparing multiple large language models, that company, Crunched, built its AI Excel analyst on Claude. Three qualities decided it, according to Anthropic's case study: speed, accuracy on quantitative tasks, and reliable performance across complex financial modeling workflows with many steps.